A hobbyist named Ruth runs tabletop games and already has a JavaScript function that rolls dice. Until now she has run it by hand and pasted the numbers into her conversation with Claude. She would like Claude to run it directly.

She can offer the function as a tool on an MCP server, a program that gives Claude tools to call. In the MCP TypeScript SDK, which works from plain JavaScript, `server.registerTool` adds a tool to an `McpServer`. It takes three arguments: the tool's name, an object with `title`, `description` and `inputSchema`, and the handler that runs when Claude calls the tool.

```js
server.registerTool(
  'roll_dice',
  {
    title: 'Roll dice',
    description: 'Roll `count` dice with `sides` sides each. Returns each roll and the total.',
    inputSchema: {
      sides: z.number().int().min(2).max(100),
      count: z.number().int().min(1).max(10).default(1),
    },
  },
  async ({ sides, count }) => {
    const rolls = Array.from({ length: count }, () => 1 + Math.floor(Math.random() * sides));
    return { content: [{ type: 'text', text: rolls.join(', ') }] };
  },
);
```

Here `z` is imported from `zod`.